**Memo to the network team: addresses needed for IP allowlisting on Claude Managed Agents**

We plan to enable IP allowlisting, a beta feature, for our Claude organization. It suits us because our requests leave from fixed public IP addresses that we control, and because we use Claude Managed Agents (beta) on the first-party Claude API, the only platform where the allowlist works for Managed Agents.

**Effect.** Covered endpoints, among them those for agents, sessions and vaults, will reject any request from an address that is not listed. On the covered Managed Agents endpoints, an API key and a Workload Identity Federation access token are treated alike, so a stolen one becomes much harder to use there.

**What we need from you.** Please send the public IPv4 and IPv6 addresses or ranges that outbound traffic uses, for each network in the organization. Flag home and mobile connections, which can change unannounced. The setting applies to everyone, and a forgotten address is cut off from the covered endpoints and from the Claude Console. An organization admin will add the complete set before saving.

**Three groups to double-check**

- Servers that return tool results or approvals: without them, sessions awaiting a reply remain paused.
- Self-hosted sandbox workers and the sandboxes they launch: without them, sessions can sit queued or stop progressing.
- People and scripts that stop agents: without them, nobody at those addresses can interrupt a session, which goes on running.

**What to leave out.** Sessions in cloud environments have no address to add, including those started by a scheduled deployment. The allowlist governs our requests rather than the agents, so we will still limit each environment's network. It is also no containment for an agent holding a Claude API key or access token, and we keep both away from agents, even in vaults.